An escalation from a Lead of a Model Context Protocol (MCP) group is handled by one designated Core Maintainer. The Core Maintainer group picks one of its members, who should not share organizational affiliation with the parties involved, to resolve the issue and report back to the group. That person provides binding guidance, requests more information, or recommends that the full Core Maintainer group deliberate. An escalation should receive an initial response within 5 business days.